**Checking for missed events when asking on a timer**

Dmitri's script asks a server for new email every so often. He put his "we missed something" handling inside the error branch, and it never runs, even after the laptop was off for a week.

He is looking in the wrong place. The script uses poll mode of the MCP (Model Context Protocol) Events extension, SEP-3415 (created 2026-10-05, status Final), in which the client sends `events/poll` requests and gets responses. A gap, meaning that delivery started later than the cursor (the saved stream position) he supplied, is never reported as a JSON-RPC error. It arrives in the result body:

```
{events:[], cursor:<fresh>, truncated:true, hasMore, nextPollMs}
```

Dmitri should check `truncated` in the result. When it is `true`, his script should persist the fresh `cursor` and treat the situation as a possible gap, without resubscribing.